`versions.list`, reached as `client.organization.plugins.versions.list` in the Anthropic Python SDK, takes a plugin ID and returns that plugin's versions from the Claude Enterprise Plugins API. Looping over the result requests further pages automatically when they are needed. Each item exposes fields such as `id` and `manifest_version`. The call needs the `read:plugins` scope.

```python
client = anthropic.Anthropic()

versions = client.organization.plugins.versions.list(
    "plugin_01Hq3vX8kZcN2mB7pR4tY9wL", limit=50
)

for version in versions:
    print(f"{version.id}: {version.manifest_version}")
```